**Q: In MCP Apps, why does the server declare its UI up front as a resource instead of just sending HTML back when the tool runs?**

SEP-1865, the Model Context Protocol proposal for MCP Apps (created 2025-11-21, Final status), treats a UI as a predeclared resource with a `ui://` URI, and each tool points to its UI through metadata. That design has three benefits. The host, meaning the application that displays the UI, can fetch the template before the tool executes, which improves performance. The template (presentation) also stays separate from the tool results (data), which makes caching easier. Finally, UI resources can be put through a security review. The SEP is preserved as a record of the accepted design, and the current specification holds the authoritative requirements.